Closing out the month, a bookkeeper for a toy seller needs to see earnings for the whole business and also for individual items. He asks whether Claude can reach both views.

The Helium 10 plugin for Claude, whose marketplace listing mentions analyzing profitability, names profit-and-loss tools at two levels. Four are at the account level:

- `get_account_profit_and_loss_breakdown`
- `get_account_profit_and_loss_breakdown_series`
- `get_account_profit_and_loss_summary`
- `get_account_profit_and_loss_summary_series`

Three are at the product level:

- `get_product_profit_and_loss_breakdown`
- `get_product_profit_and_loss_breakdown_series`
- `get_product_profit_and_loss_summary`

The account tools cover the whole-business view and the product tools cover individual items. Both levels list a breakdown, a breakdown series and a summary, and the account level also lists a summary series. The toy seller must hold an active Helium 10 Diamond plan, because the plugin does not support lower-tier accounts.